# Parents, children and siblings in an Anthropic SDK trace

An OpenTelemetry trace is a tree of spans, each recording one operation. The Anthropic SDK emits a span for every request it sends and every tool use its tool runner runs. Four rules place those spans in the tree.

**Your spans above the SDK's.** SDK spans nest under your spans when you call the SDK from inside one of them. If they don't nest, or if the spans a tool creates fall outside the tool span, check where the call is made and how the tracer provider (the object that creates spans) is set up. In Go, a tool must start its spans from the `ctx` that the tool runner passes to it.

**Streams.** Spans started while reading a stream sit beside the SDK span as siblings, never below it. One span of your own, wrapped around both the call and the read loop, groups them with the request.

**MCP tools.** During an MCP tool call, the SDK's tool span is the current span. When the MCP client library puts trace context in `_meta`, a server that reads it can add spans under that tool span. Python's `mcp` package does so from version 2.0, as does C#'s `ModelContextProtocol` package. The TypeScript, Go, Java, Ruby, and PHP MCP SDKs don't on their own.

**Self-hosted sandboxes.** In a Managed Agents self-hosted sandbox, your sandbox runs the tools, so the SDK rather than the API produces tool spans. The environment worker in the Python, TypeScript, and Go SDKs emits a span per tool run and per request sent, under one `anthropic.environment.work` span per work item. When the worker sends a tool result, the API span for that request is a child of its SDK span.